The "Common Issues & Troubleshooting Checklist" is a file in the Zoom plugin, a Claude plugin kept under `partner-built/zoom-plugin` in Anthropic's knowledge-work-plugins repository on GitHub. It covers the Zoom Meeting SDK for Windows and sorts problems into two groups. Build issues are problems during compilation, which appear as Visual Studio errors. Runtime issues are problems that occur when the executable is running, such as trouble authenticating or joining a meeting.